Claude should be able to upload review cuts at a film post-production house, and the developer requested write access when setting up signed-token login to the media server. Uploads are still denied.

The setup is an `oauth2_jwt_bearer` credential in the Claude Tag API, which is in beta for Claude Enterprise organizations only. Claude Tag signs a JSON Web Token (JWT) and exchanges it for an access token. Two optional `auth` fields fill in claims: `subject` sets `sub`, and `scope` sets `scope`.

```json
{
  "subject": "review-bot",
  "scope": "media.write"
}
```

Claude Tag sends `scope` only inside the JWT. A service that doesn't read it there can issue an access token with less access than requested, as here, or with more. The developer should find out whether the media server reads that claim and check what it really grants.